# The path of one request through the refusal fallback middleware

The Claude SDKs for Python, TypeScript, C#, Go, Java, PHP and Ruby offer a beta middleware that retries refused messages on other models. The steps below follow a non-streaming request through it.

1. **Scope check.** Only Create a Message calls made through the beta namespace are handled, streaming or not. Every other call passes through untouched.
2. **Conflict check.** If the request sets `fallbacks`, the SDK raises an error and nothing leaves the client.
3. **First response.** An error here comes back as usual. A retry happens only for `stop_reason: "refusal"`, whatever the refusal's category.
4. **Choosing an entry.** The fallback list, which has no default, holds entries shaped like a `fallbacks` entry, and they're tried in order. It can be any length and name any model, although a model outside the permitted fallback models answers at the normal price, with no credit. An empty list disables the middleware.
5. **Building the retry.** The middleware takes the original request and applies a single entry. A value replaces the request's value, `null` removes the field, and an omitted field is inherited. Subfields of `output_config` follow those rules individually. The second entry never inherits the first entry's changes.
6. **Returning the result.** Without streaming, every refusal is retried, whether or not it carries a credit token. The returned message opens with one `fallback` block for each handover between models, and its `usage` is that of the last request. If the list runs out, the caller gets the last refusal unchanged.

PHP differs at step 6: it adds a `fallback` block only for a retry that carried a token, and in that case it fills `usage.iterations` too.